The portfolio-rebalance-review skill in Anthropic's Claude for Financial Advisors plugin has an ask-and-stop rule for when a portfolio system is connected but no connected system can return structured holdings. In a single turn, Claude names what it needs (each holding with quantity, market value and cost basis, and each account's registration), offers a document-store search, then an upload or a paste, and writes no review until the holdings arrive. Among missing sources, this is the skill's one exception to carrying on with the best pass the connected systems allow.